In the template of the StockPilot weekly-report skill, found in Anthropic's anthropics/cwc-workshops repository, two of the tables have these layouts. The Stockouts table, for items with nothing on hand, uses the columns SKU, Product, Warehouse and Days out. The Open POs table, for open purchase orders, uses PO, SKU, Qty, Supplier and ETA.

```markdown
## Stockouts (on_hand = 0)
| SKU | Product | Warehouse | Days out |

## Open POs
| PO | SKU | Qty | Supplier | ETA |
```